A session summary from Claude Code is never longer than 400 characters, whether it was generated automatically or requested with `/recap`. The automatic kind is enabled by default regardless of your plan or provider, though it is not shown in non-interactive mode. If you would rather not see a summary line each time you come back to the terminal, run `/config` and switch off the option named **Session recap**.